**Fewer trips away from the editor**

Devraj maintains an internal scheduling app for a veterinary clinic. Every release sends him through several windows: one to write code, another to publish, a third to watch what the running app reports, and a fourth to adjust settings. He loses his place each time he switches.

The Vercel plugin for Claude Code addresses this by integrating Vercel's deployment platform into the development workflow. It enables three kinds of work without leaving the coding environment: production deployments, real-time log monitoring, and project configuration.

Each has an entry point in Claude Code. Devraj runs `/deploy` to push the app to production, `/vercel-logs` to fetch and analyze deployment logs, and `/vercel-setup` to initialize the Vercel CLI, Vercel's command-line tool, and link his project. Publishing, monitoring and setup all happen where he writes the code.